**My manager thinks Claude's browser and computer toolsets are turnkey: install the SDK, get a working agent. What's missing from that picture?**

Several pieces come from you. The beta toolsets in the Python and TypeScript SDKs ship without a browser, a desktop, a ready-made driver, or a URL policy. What the SDK does is run the checks you configure, send each call that passes to your driver, and build the `tool_result` from what the driver returns.

The driver is the code that operates the browser or desktop. You can take one from a partner integration, which brings an agent down to a few lines of code, or implement your own, for instance with a browser automation library such as Playwright. The URL policy, which the SDK calls before each `navigate` to a URL, is yours to write.